**The gateway's tool list as the reference for `configs` names**

The AgentCore Gateway's tool list shows the exact name of each MCP tool, and that exact name is what a `configs` entry (C#, Go: `Configs`) needs in Claude Managed Agents on Amazon Bedrock (beta). An entry with any other name does not apply, and the tool follows its toolset's `default_config`. Compare your entries with the list again each time the gateway's targets, meaning the Lambda functions, MCP servers or other things behind it, or its tools change.